# Decision guide: `.ps1`, `.cmd` or `.exe` for a Windows status line in Claude Desktop on 3P

Claude Desktop on third-party (3P) can show a status line, one line of your own text above the message box, by running the program named in the `sessionStatusLine` key. On Windows, the file type you pick affects which failures you'll meet. Each failure below appears in `main.log` on the user's device, in entries that mention `sessionStatusLine`.

**Whatever the type, where does the file live?** It must be under `Program Files` or `Program Files (x86)` on the drive where Windows is installed. A path outside `Program Files` leads to a `was not run` entry, as does a folder that users can write to. The entry names the cause, and that cause is what you fix.

**Does Group Policy restrict scripts?** An execution policy that blocks a `.ps1` script makes it end with exit code 1.

- If only signed scripts are allowed, sign the `.ps1` script with a certificate that each device trusts, and add that certificate to each device's Trusted Publishers store.
- If scripts are turned off, choose a `.cmd` or `.exe` file.

**Does startup time matter?** The program has 10 seconds, and one that runs past the limit is logged as `was stopped after 10 seconds`. A `.ps1` script can start slowly during the first few minutes after a user first opens Claude Desktop, while a `.cmd` or `.exe` file starts faster.

- If the line shows up once a later turn ends or the app regains focus, nothing needs fixing, and the `.ps1` script can stay.
- If you want the quicker start, move to a `.cmd` or `.exe` file.